**A coworker told me API keys lost the ability to invite members to Claude Console organizations, but our old invite script still runs fine. Is she wrong, or are we special?**

She's right about the default, which changed on January 7, 2027: API keys can no longer perform sensitive actions such as inviting members. Your script probably survives because of a setting that lets API keys perform sensitive actions. Anthropic switched it on for most organizations whose keys had recently done such things, so that existing scripts would keep working. Ask one of your admins to look at that setting. It grants more than invitations, since it also lets API keys manage admins. Access tokens are the intended credential for sensitive actions.